`chatTabEnabled` is a managed configuration key for third-party (3P) deployments of Claude Desktop, and it controls the Chat tab. Claude Desktop v1.13576.0, released on 2026-06-16, introduced the key when it added the Chat tab to 3P deployments. The Chat tab was released there as a beta feature.